A corporate launcher that takes an exclusive resource before starting Claude Code needs a check for the case where it holds that resource already. The case comes up because a Claude Code process running under the launcher can start another one from the same binary, and that nested process goes through the launcher again. Being called from within itself is normal for a script configured with `CLAUDE_CODE_PROCESS_WRAPPER`, which takes effect in v2.1.208 and later on platforms other than Windows.